**What does `86400L` do in this Claude upload?**

*Saw this in a pull request. I guessed milliseconds, which would be about a minute and a half, and that seems oddly short.*

```java
FileMetadata temporary = client.files().upload(
    FileUploadParams.builder()
        .file(Paths.get("/path/to/doc.pdf"))
        .expiresInSeconds(86400L)
        .build());
```

It's seconds, as the method name says. In the Claude Java SDK, placing `.expiresInSeconds(86400L)` between `.file(...)` and `.build()` makes the Files API upload expire 86,400 seconds, or one day, after the upload. The value can't be changed later, and once the file has expired, any message that references it fails. When reviewing, remember that this expiry is not a guaranteed-deletion control. The snippet sends no beta header, which is correct for the out-of-beta Files API on SDK 2.56.0 or later.